**Get Messages Usage Report URL on Google Cloud (Anthropic managed)**

On Google Cloud (Anthropic managed), Get Messages Usage Report is served from the host `claude.googleapis.com`:

```
https://claude.googleapis.com/v1/projects/$ANTHROPIC_GOOGLE_CLOUD_PROJECT/locations/global/claudeOrganization/invoke/v1/organizations/usage_report/messages
```

The URL path contains the Google Cloud project, supplied by `$ANTHROPIC_GOOGLE_CLOUD_PROJECT`, and the location `global`. It ends with the endpoint's ordinary path, `/v1/organizations/usage_report/messages`. The endpoint reports an organization's Messages API usage in time buckets and belongs to the legacy Usage and Cost API, so new integrations should use `GET /v1/organizations/analytics/usage`.